**Q: Tortious interference with contract: elements and authority in the litigation-legal plugin's claim-chart templates?**

Anthropic's litigation-legal plugin bases this template on Restatement (Second) of Torts § 766 and CACI 2201 (CACI is California's pattern jury instruction set). The claim-chart skill lists five baseline elements:

1. Existence of a valid contract between plaintiff and a third party
2. Defendant's knowledge of the contract
3. Defendant's intentional acts designed to induce breach or disruption
4. Actual breach or disruption
5. Damages

Treat the list as a starting point. The elements stated in your jurisdiction's pattern instruction or governing statute control, and any changes should be made to the list before mapping begins.